**Chatty question, sorry! We have a `wag` credential for `https://mcp.example.com/tickets` and we're rolling self-hosted Claude Managed Agents back. Does that host get to stay on the allow lists? And what if pulling it breaks startup?**

It comes off. In a rollback that involves workload authorization grants (beta), `mcp.example.com`, the host of every other `wag` credential, and the host of each authorization server stay out of the old release's `mcp` lists and out of `CMA_MCP__ALLOWED_HOSTNAMES`.

If a server then can't start because some other setting lists those hosts, remove them from that setting too, along with any entry that the removal leaves empty. Note what you removed: on a release with grants, putting it back is the final step of the rollback.